A backend developer at a furniture retailer is writing typed models for a tool that manages her company's keys for Claude. She wants an enumeration for the kind of key, and she needs the exact strings so that nothing falls through her switch statement.

The Claude API's organization API key reference defines `APIKeyType`, the type of an API key, with four possible values:

```
APIKeyType = "legacy_admin" or "legacy_workspace" or "service_account" or "user"
```

Her enumeration therefore has four members: `"legacy_admin"`, `"legacy_workspace"`, `"service_account"` and `"user"`.

She keeps it separate from the `type` field of `APIKeyCreatedBy`, another object in the same reference. That field describes the actor that created the object and allows only `"service_account"` or `"user"`. The two share those strings, but `APIKeyType` describes the key itself and also includes the two values that begin with `legacy_`.